The `permissions` object in a team's Claude Code `.claude/settings.json` can hold `allow`, `ask` and `deny` lists. This one runs npm scripts without asking (once the folder is trusted), confirms before git pushes, and denies reads of env files and the secrets folder.

```json
"permissions": {
  "allow": ["Bash(npm run *)"],
  "ask": ["Bash(git push *)"],
  "deny": ["Read(./.env)", "Read(./.env.*)", "Read(./secrets/**)"]
}
```

Rules match the command and path as written. `Bash(git push *)` doesn't match `git -C . push`, and some Bash commands can still read a file covered by a `Read` deny rule, such as `grep -r` run from the directory containing it.